Guessing which files matter was the hard part of a bot that comments on failed builds. Its developer stuffed a dozen likely source files into every prompt and still often missed the one with the bug.

With the text editor tool in the Messages API request, that choice moves to Claude. Given the tool and a prompt that may call for examining or changing files, a supported model such as `claude-opus-5-6` assesses what it needs to see. The API response then holds a `tool_use` content block, Claude's structured request, with the `view` command. `view` reads a file or lists a directory:

```json
{
  "type": "tool_use",
  "id": "toolu_02B19r91rw91mr917835mr9",
  "name": "str_replace_based_edit_tool",
  "input": {
    "command": "view",
    "path": "src/"
  }
}
```

The bot runs the command on its own checkout, since the tool is client-side, and returns the listing to Claude.